A software conglomerate reruns its September Claude spend report in October and gets a different total. In between, it linked a newly acquired company under its parent organization, and a sold subsidiary left.

Membership changes alter past totals in the Usage and Cost Analytics API (in beta). A report made with a parent organization's `read:analytics` key covers the child organizations linked at the time of the request. The acquired company's usage from before it joined is included, and all usage of the departed subsidiary is left out, even for the days when it was a member.

One more exclusion is silent: child organizations with HIPAA readiness enabled are omitted, and nothing in the response says so. To see which children have rows, the developer can add `group_by[]=organization_id` and compare the returned IDs with the company's own list of subsidiaries.